# Spelling card: raw-schema identifiers in the Claude PHP, Ruby and Rust SDKs

Structured outputs make a Claude API response follow a JSON schema sent with the request. When the schema is supplied as plain JSON data instead of being derived from a language type, it is called a raw schema. The concept is the same in each SDK, but the names are spelled differently.

| Item | PHP | Ruby | Rust |
|---|---|---|---|
| Schema value | associative array | nested hash with symbol keys | `json!({...})` from `serde_json` |
| Format object | `JSONOutputFormat::with(schema: ...)` | plain hash with `type: "json_schema"` | `JsonOutputFormat::new(...)` |
| Output config | `outputConfig:` | `output_config:` | `.output_config(...)` |
| Token limit | `maxTokens:` | `max_tokens:` | `.max_tokens(...)` |

**Capital letters.** PHP writes all four letters of JSON in capitals, giving `JSONOutputFormat`. Rust capitalizes only the J, giving `JsonOutputFormat`. Ruby needs no class here.

**PHP argument names.** The named arguments of `$client->messages->create()` are camelCase, so the API's `max_tokens` and `output_config` become `maxTokens:` and `outputConfig:`. A message is still an ordinary array, such as `['role' => 'user', 'content' => '...']`.

**PHP nesting.** The array goes into the inner `with()` call, and that result goes into the outer one:

```php
use Anthropic\Messages\OutputConfig;
use Anthropic\Messages\JSONOutputFormat;

$config = OutputConfig::with(format: JSONOutputFormat::with(schema: $schema));
```

**Destination.** Whichever data form holds the schema, all three SDKs send it in the `format` field of the output config.

**Unsupported constraints.** The API answers unsupported schema features with a 400 error. Rust programs have a helper for constraints such as `minimum`: running the schema through `anthropic::json_schema::transform()` before the request relocates them into the field descriptions. Every object in the schema also needs `additionalProperties` set to `false`.